**Q: I've read both descriptions and still can't name the one thing that separates programmatic tool calling from normal tool use. What is it?**

The destination of the tool result. Under standard tool use on the Claude API, every result is placed in Claude's context, even though most of that intermediate data is never needed again. Under programmatic tool calling (PTC), Claude writes a script that makes the calls, and each result returns to that running script instead of to Claude's context. Claude receives only the script's final output.

Take a profile lookup followed by an order lookup. Standard tool use shows Claude both results, while PTC shows Claude only what the script outputs at the end.